To keep laboratory results comparable longitudinally and cross-sectionally, a protocol can call for one consistent method throughout the study or one central laboratory for a multi-site trial. The same protocol should address compliance with the Clinical Laboratory Improvement Amendments (CLIA) of 1988, or briefly explain why such compliance is not required, and state whether tests like diagnostics are commercially available or under concurrent development. This guidance on laboratory evaluations is in Section 8.1 of `FDA-Clinical-Protocol-Template.md`, an asset of the clinical-trial-protocol skill in the anthropics/healthcare GitHub repository.